**We can put the Claude EFS bucket in whatever AWS region we like, right? Our team normally works in GovCloud.**

That won't work. The Terraform setup file for Enterprise Frontier Safeguards (EFS) on Claude Platform runs only in the standard AWS regions. In AWS GovCloud (US), China or another separate part of AWS, the apply halts with nothing created.

Within standard AWS, the bucket and its KMS key land in the region that `AWS_REGION` sets. Anthropic recommends us-east-1, but what counts is the region entered in the Claude Console: a bucket anywhere else fails the Console's "Test setup" check.

Two more conditions stop the apply. One is a mismatch between the `region` variable and the region set by `AWS_REGION` or your AWS profile. The other is a bucket name that is already taken, whether in your account or someone else's.